Tomás maintains a game's build scripts and finds his Claude Code sessions chattier than a colleague's. Whenever Claude starts a new script while an older one is still going, he is asked to confirm the older script's leftover commands, even though the automatic reviewer had no objection to the new script.

The difference can be the version. Both use Code Mode, the experimental Claude Code feature in which Claude writes JavaScript that makes several tool calls in one step, together with auto mode, whose classifier reviews that code. Before v2.1.327, Claude Code could ask about the remaining calls in running code once Claude started new code, even if the classifier allowed the new code. Tomás can check his version:

```bash
claude --version
```

Updating to v2.1.327 or later gives him fewer of these prompts. Some can still appear, for example after he approves code himself following repeated classifier blocks.